**Since the agent holds the model and system prompt, surely `agent.id()` is what I pass when sending a message in Claude Managed Agents? Java, if that matters.**

No, the message goes to a session. The agent is the reusable configuration, and a session is started from it with `client.beta().sessions().create(...)`. User messages are events on that session, so in the Java SDK the first argument of `client.beta().sessions().events().send(...)` is `session.id()`:

```java
client.beta().sessions().events().send(session.id(), EventSendParams.builder()
    .addEvent(BetaManagedAgentsUserMessageEventParams.builder()
        .addTextContent("Summarize the repo README")
        .build())
    .build());
```

The agent ID is used when creating the session and in calls such as `client.beta().agents().update(...)`. Open the session's event stream before this send, because events that occur before it opens are not delivered on it.